**How managed MCP tools appear in a Code session**

In Claude Desktop on 3P (third-party), a Code session can use tools from the organization's managed MCP (Model Context Protocol) servers without connecting or signing in to them itself. Connecting and authenticating are the desktop app's job, and what reaches the session is just the list of tools that results. The configuration key that brings these managed servers into Code sessions is `managedMcpServers`.